# Troubleshooting: `/context` and `/status` on Amazon Bedrock

Two slash commands in Claude Code can reveal problems with an Amazon Bedrock setup. Each symptom below has its own cause and fix.

## Every tool group in `/context` shows 0 tokens

**How the count works.** When Claude Code runs on Amazon Bedrock, `/context` gets the token figure for each tool group by sending that group's tool schemas (the definitions of the tools) to the Amazon Bedrock count-tokens API.

**Cause.** Before v2.1.196, the schemas that Claude Code sent included fields that the count-tokens API doesn't accept. Amazon Bedrock rejected the request, and each tool group was reported as 0 tokens.

**Fix.** Update Claude Code to v2.1.196 or later.

## `/status` does not show `Amazon Bedrock (Mantle)`

**Expected result.** Mantle is an Amazon Bedrock endpoint with its own model lineup, and Claude Code uses it when the `CLAUDE_CODE_USE_MANTLE` environment variable is set. With the variable in effect, `/status` shows `Amazon Bedrock (Mantle)`.

**Cause.** When that label is missing even though you set the variable, the variable is not reaching the Claude Code process.

**Fix.** Use one of these two approaches:

1. Confirm that `CLAUDE_CODE_USE_MANTLE` is exported in the same shell in which you ran `claude`.
2. Set `CLAUDE_CODE_USE_MANTLE` in the `env` block of your Claude Code settings file.

Run `/status` afterward and look for the `Amazon Bedrock (Mantle)` label to confirm the change.